**How do I turn MCP off for everyone in Claude Code?**

Deploy a `managed-mcp.json` file whose server map is empty:

```json
{
  "mcpServers": {}
}
```

That file gives the administrator exclusive control over MCP (Model Context Protocol) servers, and an empty map defines none.

"Off" has exceptions, though. Servers that load under exclusive control still load. These include servers you provide through the `managedMcpServers` managed setting and in-process servers registered by the app that started the session, such as the VS Code extension's own server. The server Claude Code creates when a mod adds tools also keeps loading. To block the tools that your users' mods add, stop user-installed mods from loading.